**Choosing the compaction moment yourself in a Claude tool runner**

Sometimes an application, not a token count, should determine when a tool runner conversation gets summarized. The TypeScript and Ruby SDKs for Claude API version `2026-10-21` support this with a method on the runner that `client.beta.messages.toolRunner` (TypeScript) or `client.beta.messages.tool_runner` (Ruby) returns. Ruby code invokes `#compact_before_next_turn` on that runner, and the TypeScript counterpart is `runner.compactBeforeNextTurn()`.

```ruby
# Ruby
runner.compact_before_next_turn
```

```typescript
// TypeScript
runner.compactBeforeNextTurn();
```